The scheduler setting `scheduler.max_concurrent_turns`, left at its default, lets each self-hosted Claude Managed Agents server run up to 128 dynamic workflow agents at once. These come on top of the server's 128 other turns. Dynamic workflows are a beta feature in which an agent writes a script that starts many agents and combines their results, and the server runs that script in the background as a workflow run. The agents that such scripts start are the workflow agents counted toward the 128.